**Reply to a colleague: why your cached conversation cost more after the fallback**

You asked why a long, well-cached chat on the Claude API became more expensive at the moment one Claude model refused and your own code retried on another. Three things are in play.

First, the cache did not travel with the conversation. A prompt cache is tied to one model, so the fallback model could not read what the refusing model had stored. Your retry wrote the conversation into the fallback model's own cache.

Second, fallback credit exists for this situation, and your code did not claim it. With the credit, the portion of the conversation that was already cached is billed at the cache read price instead. Server-side fallback and client-side fallback apply it without any work from you. You wrote the retry by hand, so you redeem it by sending the token from the refusal with the retry.

Third, the retry is its own charge at the fallback model's prices. It sits on top of the refusal's charge when the refusal is billed. You mentioned that this refusal was not billed, which removes only the first charge and leaves the retry payable.

I also noticed that your router sends the next turn back to the original model. That attempt is likely to be declined again. Sending later turns to the model that answered avoids it, and the price is that you do without the first model for those turns. Decide whether that trade suits your product.